`"adaptive"` is the one thinking type that Claude Sonnet 5.6 accepts in the Messages API. Under it, the model chooses when to think and how much thinking to do. A request selects it explicitly with the setting below, or gets it by leaving out the `thinking` field, which the C# and Go SDKs spell `Thinking`. Neither switching thinking off nor setting a thinking budget is possible on this model.

```python
thinking={"type": "adaptive"}
```